The Zoom Video SDK for Linux requires PulseAudio for its raw audio functions. This requirement is stated in the PulseAudio setup guide that ships with the video-sdk skill of the Zoom plugin for Claude, found at `partner-built/zoom-plugin` in the anthropics/knowledge-work-plugins GitHub repository. The guide also names the consequence of leaving PulseAudio out: the SDK's audio raw data callbacks will not work.